A ferry operator keeps Claude's Slack sessions on its own servers. Its network engineer wonders whether the allow and block rules written for Claude will do anything there, or whether they quietly sit unused.

Those rules are domain entries in a Claude Tag Bundle, managed through the Claude Tag API (beta, available to Claude Enterprise organizations only). A domain entry acts only on a request that travels through Agent Proxy, the proxy that checks requests against the entries. Traffic that takes another route is neither allowed nor blocked by them.

For an environment that the ferry operator hosts, the entries therefore count only if that environment's sessions send their requests through an Agent Proxy. The operator can run one itself; the Claude Code documentation covers this under Self-hosted Agent Proxy. The engineer should confirm that routing before relying on any block entry.